The regulatory-legal plugin in Anthropic's claude-for-legal repository is meant for three roles. Compliance or regulatory counsel use it for watchlist maintenance, gap triage and policy update coordination. Privacy or product counsel receive filtered alerts relevant to their area. The GC (general counsel) is the escalation recipient for material gaps with deadlines, a gap being something the plugin surfaces when it diffs a new regulation against the team's policy library.